**No more pasting the same request**

A technical writer named Joanne stores one sentence in her notes app and copies it into Claude on her phone each time she starts a coding session: "Update the changelog." The copy-and-paste routine is getting old.

In a `claude://code/new` link to the Claude mobile app (iOS or Android), the optional `q` parameter holds text to prefill in the new-session composer, the box where a new Claude Code session's request is written:

```
claude://code/new?q=Update%20the%20changelog
```

The name `prompt` is accepted as an alias for `q`, so this version is equivalent:

```
claude://code/new?prompt=Update%20the%20changelog
```

Under either name, the text must be URL-encoded, which is why the spaces appear as `%20`. Joanne can save the link as a shortcut, provided her account has Claude Code access.